**The user turn's two inherited jobs**

The user turn takes over two tasks that prefill, a partial assistant message for Claude to continue, used to handle. Claude 4.6 and later models and Claude Mythos Preview no longer accept prefill on the last assistant turn. For avoiding unnecessary refusals, clear prompting in the `user` message should be sufficient, since Claude on these models is much better at appropriate refusals. For very long conversations, the periodic context or role-consistency reminders that were once prefilled get injected into the user turn.